A small firm maintains a .NET inventory tool for auto-parts shops. One engineer wants a throwaway console program to try Claude on cleaning up part descriptions, but he doesn't know the package name or which namespaces to bring in.

The C# SDK for the Claude API is a package called simply `Anthropic`. A new console project with the package added takes three commands:

```bash
dotnet new console -n ClaudeQuickstart
cd ClaudeQuickstart
dotnet add package Anthropic
```

He then replaces the contents of `Program.cs`, beginning with two imports before creating the client:

```csharp
using Anthropic;
using Anthropic.Models.Messages;

var client = new AnthropicClient();
```

The rest of the file holds his request to Claude and the code that prints the reply. Once it is written, `dotnet run` starts the program. The client needs either `ANTHROPIC_API_KEY` in the environment or a prior sign-in with `ant auth login`.